# Questions and Answers on Tool Choice in Anthropic's Marketing Plugin

These answers concern the marketing plugin in the GitHub repository anthropics/knowledge-work-plugins and the connector list in its file CONNECTORS.md. A connector is an outside tool attached to the plugin through an MCP server.

**Is the plugin tied to particular products?**
CONNECTORS.md says that plugins are tool-agnostic. They describe workflows by category, with design, SEO and email marketing given as examples, and not by specific product. In plugin files a category appears as a placeholder beginning with `~~`.

**Which design tools does it list?**
The Design category, written `~~design`, has two included servers: Canva and Figma. Adobe Creative Cloud is named as a further option.

**What is included for email marketing?**
Klaviyo is the included server for `~~email marketing`. Users of Mailchimp, Brevo or Customer.io will find those three products under the category's other options.

**Is Klaviyo the only product that `~~email marketing` can mean?**
It is not. Because the workflow names a category, the placeholder stands for whichever email marketing tool the user has connected.

**Which server is included for the knowledge base?**
Notion fills the `~~knowledge base` category as the included server. Confluence and Guru are the alternatives the plugin names.

**How do these three categories compare?**
Design has two included servers and one named alternative. Knowledge base has one included server and two alternatives, and Email marketing has one included server and three alternatives.